Each sample request in the Claude Platform quickstart's Java, PHP, Ruby and Rust programs names the model that should answer. Deciding which name belongs there in a real project raises two questions: how capable is each Claude model, and how much does it cost? The answers vary from one Claude model to another. Both comparisons, capability and cost, are found in the Models overview, which the quickstart lists as a place to explore after the basics.